**Getting an integration or project setting switched on**

A User or Admin on a Claude Team or Enterprise plan who wants project sharing, public projects, capabilities, a custom integration or a native integration enabled cannot do it from their own role. Turning on the new version of projects (beta) is out of reach for those two roles as well. The person to ask for any of these six changes is an Owner or the Primary Owner.